**Q: Building a cost spreadsheet for an app on Claude Fable 5.2 that uses prompt caching. Which per-token rates go in the cells?**

You need five list prices for Claude Fable 5.2, all in USD per million tokens:

- Input: $8
- Cache write with the 5-minute duration: $10
- Cache write with the 1-hour duration: $16
- Cache read: $0.20
- Output: $40

A cache write stores a prompt prefix, and a cache read reuses it on a later request. As a worked row, writing 1 million tokens to the 1-hour cache costs $16, and each later read of those tokens costs $0.20. Keep these rates separate from Claude Fable 5.1's launch prices, which were $10, $12.50, $20, $0.25, and $50 in the same order.